Financial institutions need governance controls and compliance frameworks when they deploy AI, while infrastructure complexity typically slows their innovation. Anthropic's financial services guide to building autonomous AI agents says that both issues are addressed by running Anthropic's Claude models through a fully managed AWS service, one that it credits with enterprise-grade security, privacy and responsible AI capabilities. The service in question is Amazon Bedrock.